**Worked Example: Matching Questions to Tools in the Webull Plugin for Claude**

Suppose a Webull customer has added the Webull plugin from the Claude marketplace and wants to review an account, look into a company and organize a watchlist. The plugin lets a user do this kind of work inside the chat. The steps below pair each topic with the plugin's tools whose names relate to it.

**Step 1: Review the account.** The customer asks about the balance and the positions held. The plugin's account tools are `get_account_balance`, `get_account_list` and `get_account_positions`.

**Step 2: Look into a company.** Turning to one holding, the customer asks how analysts rate it and what price target they have set. Analyst ratings and price targets are both subjects the plugin supports, and it includes `get_analyst_rating` and `get_analyst_target_price`. A third tool in this research group is `get_company_profile`.

**Step 3: Organize a watchlist.** The customer decides to start a new watchlist, add instruments to it and remove an old list. Watchlist management is part of what the plugin offers, and the related tools are `create_watchlist`, `add_watchlist_instruments` and `delete_watchlist`.

**Other directions the conversation could take.** From here the customer might ask about real-time quotes, historical price bars or K-line charts, or move on to futures and options data. Each of these topics can be raised through the Webull plugin without leaving the chat, as can balances, positions, ratings, price targets and watchlists.